An administrator investigating a failed brokered Microsoft Entra ID sign-in in Claude Desktop on 3P can find diagnostics in the operating system's logging tools, not only inside the app. On a Windows PC the place to look is Event Viewer, and on a Mac it is the unified log. These records exist outside Claude Desktop because they are written by the component that shows the account picker and issues the token: the OS identity broker, which is Web Account Manager on Windows and is provided on macOS by Intune Company Portal with the Microsoft Enterprise SSO plug-in.